**Asked by a consultant:** A client wants the one correct configuration for computer use on Claude Sonnet 5 so they can skip evaluation. What do I hand them?

**Answer:** Give them starting points along with a plan to test, because the ideal settings depend on the use case and should come from their own testing. On resolution, Anthropic's internal testing found 1080p a good balance of performance and cost, while 720p or 1366×768 are cheaper options with strong performance for particularly cost-sensitive workloads. Resolution isn't the only thing to vary. The effort parameter, which trades intelligence against token spend and defaults to `high` on Claude Sonnet 5, can also help tune the model's behavior, so include several effort levels in the client's tests.